`event_deltas[]` is a query parameter on the Claude Managed Agents session event stream that interleaves previews with the buffered event log. Previews of `agent.message` carry the reply token by token, while previews of `agent.thinking` fire the moment extended thinking starts. Tool calls, results, retries and usage travel on that stream too, so a UI can render the whole turn as it happens. According to the road trip planner quickstart's README, the same chat without previews is seconds of blank, then a paragraph.

```
GET /v1/sessions/{id}/events/stream?event_deltas[]=agent.message&event_deltas[]=agent.thinking
```